**Why connectors must be re-added after a tunnel incident**

Adding connectors a second time, each under a new URL, is follow-up work that a Claude Enterprise organization takes on after responding to a compromised MCP tunnel. The reason lies in the step that closes the tunnel's connections: it is permanent, with no way to restore the old tunnel. That step is archiving, which an Owner performs from **Organization settings > Tunnels**.